A site reliability engineer is tightening inbound rules on the machines that run his company's Claude Code sessions. He wants probes and dashboards to keep working while everything else is shut out.

For self-hosted runners behind the Claude Code self-hosted Agent Proxy, which is in public beta, he allows these inbound paths:

- The runner's health port, from probes and monitoring. It is 8080 unless he sets `--health-port`.
- Port 9464, from monitoring that scrapes session metrics at capacity 1.
- SSH on a VM, if he needs it, and only from the network he connects from.

He blocks other inbound traffic to the runners. If he changes the health port with `--health-port`, the rule names that port instead of 8080.